A reporting developer at a publishing house sees her parser fail on the dates of newly created groups. She had expected a count of seconds, but the response from her company's Claude Enterprise tenant holds text.

In the `RBACGroup` object of the Claude API, `created_at` and `updated_at` are strings holding RFC 3339 timestamps, with the format `date-time`. The first tells when the RBAC Group was created, and the second tells when it was last updated. A response from `POST /v1/organizations/rbac_groups` shows them like this:

```json
"created_at": "2024-10-30T23:58:27.427722Z",
"updated_at": "2024-10-30T23:58:27.427722Z"
```

She fixes the bug by reading both fields with an RFC 3339 parser that accepts fractional seconds like those in the example. These objects come from the RBAC Groups API, which only Claude Enterprise organizations can use.